The election is over, and a local newspaper no longer needs its candidate-lookup agent on Claude Managed Agents on Amazon Bedrock. The editor asks whether the agent can be torn down now and brought back for the next vote. With the Anthropic Terraform provider, `terraform destroy` treats the three beta Bedrock types like this:

* `anthropic_beta_bedrock_agent` is archived permanently.
* `anthropic_beta_bedrock_memory_store` is deleted.
* `anthropic_beta_bedrock_memory` is deleted.

That means the same agent can't return after a destroy, and its stored notes are removed. Bedrock agents and memory stores also have deletion protection, an argument named `deletion_protection` that defaults to `true`. While it is on, a `terraform destroy` that would remove the agent or the store fails at the plan and destroys nothing. The developer must turn protection off in one apply and destroy in a later one.